**`build-mcp-server`**

`build-mcp-server` is the entry point among the three agent skills in the `mcp-server-dev` plugin, a reference skill set for Model Context Protocol (MCP) development. It interrogates the developer's use case, picks a deployment model and a tool-design pattern for the server, and routes to the plugin's specialized skills, `build-mcp-app` and `build-mcpb`.